`Voice mode could not find a working audio recorder in WSL` is shown by Claude Code voice dictation when the SoX recorder lacks its PulseAudio backend. WSLg sends audio through PulseAudio instead of an ALSA device, so that backend has to be installed explicitly:

```
sudo apt install sox libsox-fmt-pulse
```

Installing only `sox` brings in the ALSA backend, and that backend cannot record on WSL, which has no `/dev/snd` device.